A spend limit on a sales-assisted Claude Enterprise plan prevents usage from continuing past the configured threshold. Once the limit is reached, usage stops, and it stays stopped until one of two things happens: the next billing period begins, or an owner raises the limit. Limits are configured in Organization settings > Usage, for the organization overall or for a specific user.